Six weeks remain before a demo, and Deepak's backlog for a customer support agent is mostly connector tickets: one for the order database, one for search, one for the help articles. A partner company has the mirror-image problem, since it wants its product usable from Deepak's agent.

Both teams benefit from the Model Context Protocol (MCP), an open-source standard for connecting AI applications to external systems. For developers, MCP reduces development time and complexity when building an AI application or agent, and equally when integrating with one. Deepak, who is building the agent, would develop it as an MCP client, an application that connects to MCP servers. The partner, which is integrating with the agent, would create an MCP server to expose its data and tools. The two sides then meet through one standardized connection.